**Q: When I ask Claude in a cloud session which repositories I can add, I assume it will never list our GitHub Enterprise Server repos. Correct?**

That assumption is out of date. Claude Code 2.1.334, released December 1, 2026, improved this for Claude Code on the web: when you asked Claude in a cloud session which repositories you can add, the list could include GitHub Enterprise Server repositories. One condition applied, which is that you had connected your account on GitHub Enterprise Server. If those repositories are missing from Claude's answer, first check that the account connection is in place, then ask Claude again in the cloud session.